A data analyst asks Claude Code to pull figures through a remote MCP server, an external tool provider. Sometimes the server goes silent, and he sits watching a call that will never finish until he gives up and cancels it.

`CLAUDE_CODE_MCP_TOOL_IDLE_TIMEOUT`, available in Claude Code v2.1.187 or later, controls how much silence is tolerated, in milliseconds. If the server sends neither a response nor a progress notification for that long, the tool call aborts with an error and does not wait out the overall `MCP_TOOL_TIMEOUT`.

```bash
export CLAUDE_CODE_MCP_TOOL_IDLE_TIMEOUT="60000"
claude
```

Here, one quiet minute ends the call. The check covers stdio, HTTP, SSE, WebSocket and claude.ai connector servers. IDE servers and SDK in-process servers are outside it, and stdio servers were exempt before v2.1.203.